# Reading Union Types in the Go SDK for Claude Managed Agents

Many parameters in the beta Claude Managed Agents API accept one of several shapes. The Go SDK represents such a choice as a union struct: its type name ends in `Union`, and the caller fills in the `Of...` field for the wanted shape. Four cases illustrate the pattern.

**Tool entries.** Every element of an agent's `Tools` slice is an `anthropic.BetaAgentNewParamsToolUnion`. An agent that needs both the agent toolset (`OfAgentToolset20260401`) and an MCP toolset (`OfMCPToolset`, the tools of a declared MCP server) lists them as two separate elements of that slice.

**Permission policy.** Inside the agent toolset, the default permission policy sits under `DefaultConfig`. An empty struct in `OfAuto` picks the auto policy:

```go
DefaultConfig: anthropic.BetaManagedAgentsAgentToolsetDefaultConfigParams{
    PermissionPolicy: anthropic.BetaManagedAgentsAgentToolsetDefaultConfigParamsPermissionPolicyUnion{
        OfAuto: &anthropic.BetaManagedAgentsAutoPolicyParam{},
    },
},
```

**Agent reference.** In `anthropic.BetaSessionNewParams`, the `Agent` union accepts a plain ID through `OfString`. When the session must run a particular agent version, the typed variant carries both values:

```go
Agent: anthropic.BetaSessionNewParamsAgentUnion{
    OfBetaManagedAgentsAgent: &anthropic.BetaManagedAgentsAgentParams{
        ID:      agent.ID,
        Version: anthropic.Int(agent.Version),
    },
},
```

Code built against Go SDK 2.16.0 or an older release must write the plural `OfBetaManagedAgentsAgents` for this field.

**Async tools.** The same session parameters have an `AsyncTools` union, which turns on async tools when the session is created:

```go
AsyncTools: anthropic.BetaManagedAgentsSessionAsyncToolsParamsUnion{
    OfEnabled: &anthropic.BetaManagedAgentsSessionAsyncToolsEnabledParams{},
},
```

In both `OfAuto` and `OfEnabled`, the struct is left empty, and the chosen variant expresses the setting.